`manual` is one of the four `source` values of a plugin marketplace in the Claude Enterprise Plugins API. The platform never attempts a synchronization for such a marketplace, so its `sync_status`, the field that reports the latest synchronization outcome, is always `null`. Two related fields follow a broader rule: `last_sync_ended_at` (when the latest attempt finished) and `last_sync_read_sha` (the commit that the last synchronization read) are both `null` on any marketplace that is not synchronized.